Building the request list for a Claude Message Batch that uses a beta feature involves three nested Go types, and all three are beta versions. Message Batches run Messages API requests asynchronously. Working from the inside out in the Claude Go SDK, each conversation turn is a `BetaMessageParam` instead of a `MessageParam`, the turns go in the `Messages` field of `BetaMessageBatchNewParamsRequestParams`, and those parameters belong to a `BetaMessageBatchNewParamsRequest`.

```go
func newRequest(id string, turns []anthropic.BetaMessageParam) anthropic.BetaMessageBatchNewParamsRequest {
    return anthropic.BetaMessageBatchNewParamsRequest{
        CustomID: id,
        Params: anthropic.BetaMessageBatchNewParamsRequestParams{
            Model:     "claude-opus-5-6",
            MaxTokens: 16000,
            Messages:  turns,
        },
    }
}
```